**Bug analysis: two faults in a Managed Agents turn counter**

Consider a hypothetical reporting job that counts finished and refused turns in Managed Agents sessions on the Claude API, where streaming refusals are in beta. A refused turn is one that a safety classifier stopped for a possible policy violation. Such a turn ends, the session goes idle, and a `session.status_idle` event holds the refusal information. The job parses these events into Python dictionaries.

**First fault: an undercount.** The original version trusted one value:

```python
if event["stop_reason"]["type"] == "end_turn":
    finished += 1
```

Refused turns were added to the finished total. The value `"end_turn"` is no evidence of a normal finish, because a refused turn can report it as well.

**Second fault: a crash.** The attempted repair switched to the other field:

```python
if event["stop_details"]["type"] == "refusal":
    refused += 1
```

This line fails on the first ordinary turn. Every turn that wasn't refused has `stop_details` set to `null`, which Python parses as `None`, and `None` can't be indexed. Guarding against `None` would stop the crash but leave a gap, since some refused turns have a `null` `stop_details` too.

**Correction.** The job reads both fields, handles `null` first, and accepts `"refusal"` from either:

```python
details = event["stop_details"]
if event["stop_reason"]["type"] == "refusal" or (
    details is not None and details["type"] == "refusal"
):
    refused += 1
else:
    finished += 1
```

The two halves of the condition cover for each other. `stop_details.type` catches the refusal that reports `"end_turn"`, and `stop_reason.type` catches the one that reports `"refusal"` while its details are `null`.